After his consultancy decided to move its diagrams into Zoom, Rafael was asked to script the migration: turn each existing file into a fresh board, then confirm how each conversion went. He needs the permissions for both halves.

The partner-built Zoom plugin for Claude has a reference of Zoom's classic OAuth scopes, the named permissions that map to Zoom APIs. It places Create a new whiteboard by import under `whiteboard_import:write` for a user's import information and `whiteboard_import:write:admin` for the account's. Get whiteboard import status sits under `whiteboard_import:read` for a user and `whiteboard_import:read:admin` for the account.

Since the status call is listed only under the read scopes, Rafael requests a pair. A script limited to one user's imports takes `whiteboard_import:write` and `whiteboard_import:read`, and an account-wide one takes the two `:admin` versions.